Devraj, a platform engineer at a game studio, has decided that Claude Desktop on staff machines should get its settings from a server his team operates. He assumes this means he can skip the device management work altogether and asks whether he can close that ticket.

A profile is still involved. When Claude Desktop configuration is delivered from a bootstrap server, which is the alternative to putting the whole configuration into an MDM (device management) profile, the profile carries only the bootstrap keys. The rest of the configuration comes from the server.

The handling of that smaller profile does not change. Devraj exports it and deploys it through his MDM in the same way an administrator would export and deploy a profile that holds the full configuration.